An agent that does nothing but read files has a documented way to cut cost in the Claude Agent SDK. The read-only scheduled repository reviewer in the Claude Cookbook, written in Python, is a case in point: it only reads the repository it sweeps. For agents of this kind the recommended setting is `"low"`, and the option that takes it is `effort`, which acts as a cost control in addition to the turn and budget caps.